**I base64-decoded the end of a checkpoint's signature line and passed it to my crypto library, but verification fails. What am I missing?**

That value holds more than the signature. For checkpoints from the Access Transparency transparency log (beta, Compliance API), split the decoded bytes in two. The leading 4 bytes are the signing key's `key_hash`, which you match against the entries from `GET /v1/compliance/transparency_log/keys` to pick the verifying key. What remains after those 4 bytes is the signature.

Check the message bytes as well. The signature covers the note body, meaning every byte that precedes the blank line, and the body's trailing newline counts. If your code trims whitespace before verifying, it removes a signed byte. Take the body exactly as received, up to and including the newline on its last line.